Strict tool use, marked by `"strict": true`, applies to the tool definition that the Claude API's Java SDK derives from an annotated input class for the tool runner, its beta helper that executes tools. For a class `CalculateSum` with the fields `public double a` and `public double b`, the generated schema types both as `number`, lists both under `required` and sets `additionalProperties` to `false`.

```json
{
  "name": "calculate_sum",
  "description": "Add two numbers together",
  "input_schema": {
    "type": "object",
    "properties": {
      "a": { "description": "First number", "type": "number" },
      "b": { "description": "Second number", "type": "number" }
    },
    "required": ["a", "b"],
    "additionalProperties": false
  },
  "strict": true
}
```